The setup summary is a plain-language output of the `onboarding` skill in the Claude for Manufacturing plugin. It states what is configured and what each live connector gives that particular plant. It also has one line for each file read in Step 2, the bulk document drop, saying what the file supplied. Commercial rates appear by state, who gave them and the date, never by value. One further line reads: "Paused RFQs, supplier quotes and dashboard links will be kept on a private Open work page the first time you need one."